Staff at a museum say the archived copies of their Claude Duet conversations stop short of the latest exchanges. The developer's cache keys each transcript on session ID plus `updated_at`, and the logs show only cache hits.

For Claude Duet, that timestamp is an unreliable change signal. The Compliance API's remote session endpoints return these sessions in beta, for Claude Enterprise organizations, with `product_surface` equal to `claude_duet`, and new messages can be added while `updated_at` stays the same. Put these sessions on a timer and fetch the transcript again periodically:

```bash
curl --fail-with-body -sS \
  "https://api.anthropic.com/v1/compliance/apps/sessions/remote/$SESSION_ID/messages" \
  -H "x-api-key: $ANTHROPIC_COMPLIANCE_ACCESS_KEY" \
  -H "anthropic-version: 2026-10-21"
```

Follow `next_page` until it is `null`, since a short page does not signal the end.